Two discounts can apply to the same Claude API request. Prompt caching supplies one, and the other halves the price of every token, cache reads and cache writes among them, so the savings stack. A cost estimate should allow for cache hits being only best-effort when requests run concurrently in this mode. The feature that gives the 50% reduction is batch processing.